A power cut took down the machine hosting a greenhouse operator's self-hosted Managed Agents server at 3:10 AM, ten minutes into a review of its irrigation-planning agents' sessions. The server is back, but the review seems stuck, and its developer has already toggled the feature off and on twice.

Toggling doesn't help here. When the server crashes during a risk detection check (a pass that reviews sessions and flags high-risk ones), that check blocks new checks and clears 20 hours after it started. Turning risk detection off and on doesn't clear it.

The check began at 3:00 AM, so it clears at 11:00 PM. Until then, the server log can show `waits for an open run`, and the remedy is to wait.